Live data panels shown along with meeting participants form the interactive dashboard pattern in the Zoom plugin's Immersive Experiences guide, while custom positions with animated overlays form its game show pattern. Both Zoom Layers API patterns place people with `drawParticipant`, and the game show adds `drawImage` as well. The method that these two share, and that the guide's other four layout patterns do not list, is `drawWebView`.